**One runbook for two organizations**

A logistics company runs a dispatch app under a Claude Console organization (`platform.claude.com`) and gives office staff seats in a Claude Enterprise organization (`claude.ai`). The engineer who maintains the management scripts has begun writing two separate documents on swapping out their secrets.

A single procedure covers both. Each script holds an Admin API key, a key for the APIs that manage and report on an organization. One is a Console Admin API key and the other is an Enterprise Admin API key, and either kind is replaced in the same three steps:

1. Create a new key, following the creation steps for that kind of organization.
2. Switch the program to the new key and check that its calls succeed.
3. Delete the old key.

The runbook branches on location: Console keys are deleted at https://platform.claude.com/keys/admin-keys, Enterprise keys at https://claude.ai/admin-settings/api-access.